Empty tags such as `<revenue></revenue>` make up the XML template that a solar panel installer's reporting tool sends to Claude. Afterward, a cleanup script adds dollar signs and rounds percentages, because nothing in the prompt says how the numbers should look.

Placeholder values inside the template can carry that information. Each one shows Claude the format of its field:

```xml
<metric name="total_revenue">$0.00</metric>
<metric name="units_sold">0</metric>
<growth>0.0%</growth>
```

Anthropic's sales-report example shows the effect. Claude filled `$0.00` as `$842,567.00`, keeping the dollar sign and two decimals. It filled `0` as the whole number `15,238`. The `0.0%` placeholder became `12.8%` for one region and `-2.1%` for another, each with one decimal place and a percent sign.

The installer's developer should put a sample value of this kind in every tag, with text fields getting labels like `Region Name`.